After switching from Claude Haiku 5.5 to a model with a version number above 5.5, a team may see an error from a structured outputs schema that never caused trouble before. One thing to look for is vocabulary borrowed from outside JSON Schema. The 5.5-and-earlier models, along with Claude Mythos Preview, let most of it through, while later models reject it, which is why it shouldn't be relied on. These are nonstandard keywords, and `nullable` from OpenAPI is one of them.